`allow_on_chats_and_sessions` and `require_on_chats_and_sessions` are two optional boolean fields on `claude_project_tag_key_updated`, the Compliance API activity (from `GET /v1/compliance/activities`) for changes to a Claude project tag key, such as a cost code. The first is true when people can now put the key on chats and sessions, and it is null unless `action` is `"allow_on_chats_and_sessions_updated"`. The second is true when an admin now requires the key on chats and sessions, and it is null unless `action` is `"require_on_chats_and_sessions_updated"`.